"All sessions" became the name of the Code sessions tab in Claude Desktop v1.13576.0 on 2026-06-16, replacing "Projects". The renamed tab listed non-project sessions alongside project sessions and added a multi-select Environment filter. Find-in-page was improved in that release as well: it searched the entire session transcript instead of only the text scrolled into view.